PDF Viewer is a plugin listed on the Claude marketplace at claude.com/marketplace/plugins/pdf-viewer. Its listing says that it lets users view, annotate, and sign PDFs in a live interactive viewer. The plugin covers three activities on a PDF document: looking at it, adding markup to it, and putting a signature on it. All three take place inside that interactive viewer.